**A pairing session on the timing of background compaction**

Two engineers were reviewing a Python agent built on the Claude API. It used background compaction, the beta (header `compact-2026-09-04`) in which a summary of the conversation is requested concurrently and the returned compaction block later replaces the messages it covers.

**Newer engineer:** Why does the trigger add output tokens to input tokens?

```python
conversation_tokens = response.usage.input_tokens + response.usage.output_tokens
if conversation_tokens > COMPACT_AT_TOKENS and pending is None:
    ...  # start the compaction request
```

**Senior engineer:** The reply goes into the history, and the next request sends it. We compare the total with a threshold near our real input budget. `pending` is the compaction request in flight, and we start one only when it's `None`.

**Newer:** Could the threshold sit right at the context window's limit?

**Senior:** No. Until we swap, the conversation runs on its full history and keeps growing. We have to start while the window has room for whatever turns come in during the wait.

**Newer:** Once the block is back, can we hold it for a few turns?

**Senior:** We send the swapped history on the very first request after the block arrives. That keeps valid the thinking produced while the summary was being written. If we return thinking blocks on a model with preserved thinking, the conditions for kept thinking have to hold too.

**Newer:** What if the response's `stop_reason` isn't `"compaction"`?

**Senior:** Then there's no summary, and the request counts as failed. We leave the full history exactly as it is. With nothing pending any longer, the size check is allowed to start a new compaction request.